**Getting a personal tracker onto an Android home screen**

Someone who wants their own small tool, such as a water tracker, on the home screen of an Android phone or tablet can have Claude build it. Describing it in a regular chat is one route, and picking a template under Settings > Widgets in the Claude app is the other. Incognito chats don't support the request. The result is a custom widget made with Claude for Android, a beta feature for Pro, Max, and Ultra subscribers. It should not be confused with the separate Claude widget, whose job is to start a new chat.